**Q: My company disabled product feedback by policy, and the report item is gone from the command menu in the Claude Code VS Code extension. The slash commands should still get around that, right?**

They don't. While an organization's policy keeps product feedback off, typing `/bug` or `/feedback` in the prompt box doesn't open the problem report. Each command shows this notice in its place:

```text
Feedback is turned off by your organization's policy or this environment's settings.
```

The policy therefore closes both routes in the extension. It removes **Report a problem** from the command menu that opens when you click `/`, and it makes the two typed commands return the notice.